Take an agent in Claude Managed Agents that has built-in tools and also a custom tool for filing support tickets. The developer can decide permissions separately for each tool, and that includes the ticket tool, because custom tools can carry policies. The mechanism is called a permission policy, and the choice of type is among `auto`, `always_allow` and `always_ask`. When `auto` is chosen, three outcomes are possible. In events, the permission-related fields to look at are named `evaluation` and `evaluated_permission`.